Mid-conversation `role: "system"` messages are compatible with the Claude API's preserved-thinking prefix check when they are left in place and replayed verbatim. Cleared turn-scoped messages follow the same rule. The prefix check verifies that the conversation before a replayed thinking block is unchanged, and a message that is resent in its original position with its original content introduces no change.